A cloud administrator at a small design agency opens a fresh AWS account for Claude apps gateway, the private endpoint that sends Claude Code requests to Claude models on Amazon Bedrock. The IAM permissions are written. He asks whether he must also request each model, and how long approval will hold up the launch.

Bedrock enables model access by default in commercial regions, so one account-level gate remains beyond IAM: Anthropic's one-time use case form. If someone in the account has already submitted it, there is nothing more to do. Otherwise he takes three steps:

1. Open the Amazon Bedrock console.
2. Select an Anthropic model from the Model catalog.
3. Complete the form.

Access is granted immediately after submission. The person submitting needs certain IAM permissions; the Claude Code on Amazon Bedrock guide lists them and also covers the AWS Organizations form.